**Getting refresh tokens from Google for Claude apps gateway**

Asking Google for `offline_access` has no effect, since Google disregards that scope. A Claude apps gateway deployment that signs users in through Google Workspace obtains refresh tokens another way: it requests the three scopes `openid`, `profile` and `email`, and passes `access_type: offline` together with `prompt: consent` as additional authorization parameters.

```yaml
oidc:
  issuer: https://accounts.google.com
  client_id: <your-oauth-client-id>
  client_secret: ${OIDC_CLIENT_SECRET}
  allowed_email_domains: [example.com]
  scopes: [openid, profile, email]
  extra_auth_params: { access_type: offline, prompt: consent }
```

In `gateway.yaml`, those values belong under `oidc.scopes` and `oidc.extra_auth_params`.